**What each request contains in an embeddings-based tool search loop**

Every turn of a tool search conversation needs one request carrying the history so far along with the tools. The Python example in the Claude Cookbook's "Tool search with embeddings" recipe, from November 24, 2025, targets `claude-sonnet-5-5` through a constant called `MODEL`, caps output with `max_tokens=1024`, joins the tool library to the `tool_search` definition, and attaches the beta header that enables tool definitions in tool results. The method that receives all of this is `messages.create` on an `anthropic.Anthropic()` client named `claude_client`:

```python
claude_client.messages.create(
    model=MODEL,
    max_tokens=1024,
    tools=TOOL_LIBRARY + [TOOL_SEARCH_DEFINITION],
    messages=messages,
    extra_headers={"anthropic-beta": "advanced-tool-use-2025-11-20"},
)
```